"Why do only some of the agent's commands show up in my approval screen?" asks the developer of a static-site builder. The agent runs on Claude Managed Agents (beta) with the built-in tools (`agent_toolset_20260401`), which run inside the session sandbox. On the Claude Agent SDK, a `PreToolUse` hook had seen every call.

The cause is the per-tool `permission_policy` setting, which takes `always_allow`, `always_ask` or `auto`. The developer chose `auto`, which lets the server evaluate each call. When the server evaluates a call as safe, it runs without ever reaching the client, so the approval screen misses it.

To review every built-in tool call, set `permission_policy: always_ask`. The client then sends a `user.tool_confirmation` event for each call that pauses for approval. The field is named `permissionPolicy` in Java and PHP, and `PermissionPolicy` in C# and Go.